Question marks can replace characters in a denial message from Anthropic Sandbox Runtime (srt) when the message travels as an HTTP status phrase. Clients do not agree on how to interpret non-ASCII in a status line, so srt substitutes `?` for each such character, besides cleaning and cutting the text as it does for the violation line. This route serves clients that authenticate to the proxy, including the `GIT_SSH_COMMAND` srt injects: whatever the port, the `403` answering their CONNECT carries the reason from `network.deniedDomainReasons`.